**`input_schema`: JSON Schema for a Claude tool's parameters**

`input_schema` is the part of a Claude API client tool definition that defines the parameters the tool expects. Its value is a JSON Schema object. The schema below belongs to a `get_weather` tool. Both properties are strings with their own `description`, the `enum` restricts `unit` to two values, and only `location` is listed in `required`.

```json
{
  "type": "object",
  "properties": {
    "location": {
      "type": "string",
      "description": "The city and state, e.g. San Francisco, CA"
    },
    "unit": {
      "type": "string",
      "enum": ["celsius", "fahrenheit"],
      "description": "The unit of temperature, either 'celsius' or 'fahrenheit'"
    }
  },
  "required": ["location"]
}
```